**Do I have to juggle two tokens now, one for the fallback credit and one for resuming?**

Just one. When a Claude API request enables Resumable Messages (beta, header `resumption-2026-10-08`), the resumption token takes the place of the fallback credit token, and the credit it gives is the same. You find it at `stop_details.resumption.token` when the refusal's resumption type is `available_on_other_model`, and you pass it in `resumption.token` on a retry sent within 5 minutes.

The credit depends on having that token. Some refusals report the type `unavailable` and carry none. If you start such a turn again on another model, that request gets no fallback credit.